**Decision guide: `ant` CLI worker or SDK worker for self-hosted Managed Agents?**

Self-hosted sandboxes for Claude Managed Agents (beta) need a worker, the program that claims sessions from the queue and gets their tool calls run. Two ready-made kinds exist: the `ant` CLI worker and the SDK workers for Python, TypeScript and Go. These questions separate them.

*Should the worker start from a webhook?* A webhook-triggered worker wakes on an event rather than polling all the time. Only the SDK workers can operate this way, so the CLI is ruled out. If continuous, always-on polling is acceptable, either kind works.

*Does the agent use custom tools?* Pick an SDK worker. The `ant` CLI worker has no custom tool support.

*Do you need to control how memory stores sync?* Both kinds handle memory stores. With the CLI you get the default sync settings, while the Python, TypeScript and Go workers let you configure sync.

*Does each session need its own sandbox?* This question does not decide between them, because both support the sandbox-per-session pattern. In that pattern a poller starts a fresh sandbox for every session it claims. It is the right choice when you want stronger isolation, such as a clean filesystem, resource limits or network controls set per session. Kubernetes users have a Helm chart for it.

*Are you on Claude Models on Google Cloud (Anthropic managed)?* Then neither ready-made worker is the answer, and you implement your own.

*Do you need more control than either kind gives?* Call the Environments Work endpoints directly and write the worker yourself.